**Retiring a router that hid most of the tools**

An HR assistant has 90 actions, from booking leave to ordering badges. To stay within the cap on Claude Sonnet 5.5, its developer wrote a keyword router that picks 20 per request. The tools are strict, meaning they are marked `strict: true` with `additionalProperties: false` on every object in the schema.

Claude Sonnet 5.6 has higher complexity limits than Claude 5.5 and earlier models. One request can carry 256 strict tools instead of 20, and the limits on optional and union-type parameters don't apply. All 90 fit:

```python
tools=[{**tool, "strict": True} for tool in tools]
```

The other JSON Schema limitations for structured outputs and strict tools still apply, and most keywords outside JSON Schema return a 400 error. Set `strict: true` only on tools that need it.